**Claude Code on the web: subagents after a restart**

Claude Code on the web added automatic resuming of subagents in the 2.1.341 release, dated December 9, 2026. When a cloud session restarts, its subagents resume without the user having to do it. Their permission prompts aren't lost to the user either: they can still be answered.